Two messages in a tool result point to a faulty input rewrite in the Claude Agent SDK: `returned updatedInput that the tool refused` and `returned updatedInput that failed schema validation`. Either one blocks the call and tells you to correct the hook that produced the new arguments. When correcting it, remember that whatever the hook supplies becomes the tool's entire input, so a hook that sends only the changed field loses the rest. Copy every untouched field from `tool_input` into `updatedInput` alongside the edit, as this TypeScript fragment does with `toolInput` holding the original `tool_input`:

```typescript
updatedInput: { ...toolInput, command: "new command" }
```